An engineer at a logistics company has a cap on how much he can spend, set by his administrator, and he would like to watch it while he codes. His company routes Claude Code through a Claude apps gateway with spend limits, so the status line can show it. The status line is a bar at the bottom of Claude Code that runs his script and feeds it JSON on stdin. Behind such a gateway, the `rate_limits.spend_limit` object in that JSON describes the spend limit that applies to him.

```bash
input=$(cat)
echo "$input" | jq -r '.rate_limits.spend_limit.used_percentage // empty'
```

The object requires Claude Code v2.1.251 or later, and it appears only after the session's first API response. The `// empty` fallback keeps the output blank until then.